The error handling in a wedding-seating planner wraps every call to Claude in a try block, yet the TypeScript app still dies at startup in the new staging setup. Network logs show no outgoing request at all.

The absence of traffic is the clue. The app uses Claude Platform on AWS, the Anthropic-operated Claude service on AWS infrastructure, and its SDK client throws at construction time when the region or the `workspace_id` is missing. The failure happens on this line, before anything is sent:

```typescript
import AnthropicAws from "@anthropic-ai/aws-sdk";

const client = new AnthropicAws();
```

Staging needs both `AWS_REGION` and `ANTHROPIC_AWS_WORKSPACE_ID`, or the equivalent constructor arguments, since neither has a default. The `ant` CLI is an exception: a missing workspace ID doesn't throw there, so `ant auth status` is the way to confirm it.